**Worked example: following Claude Code work from another screen**

A developer ran Claude Code 2.1.251 (August 28, 2026) in VS Code and wanted to follow a refactoring task from claude.ai/code.

She typed `/remote-control` to turn on Remote Control. The release had replaced the extension's Remote Control banner with a pill in the footer, shown while Remote Control was on or had failed. She used the pill to open the session on claude.ai/code.

Claude then started two subagents, workers inside the same session. One ran in the foreground, and its tool calls and results streamed live to her Remote Control client, a feature new in this version. The other ran in the background, which was the default for subagents, and it showed status only.

Later, in a terminal, she tried `--resume` on a separate background session that was still running. The message named the exact command she needed, in this form:

```
claude attach <id>
```

To see related commands she ran `claude --help`, which in 2.1.251 began listing `attach`, `logs`, `stop`, `respawn` and `rm`.

Finally she ran `/schedule` to set up a cloud routine and hoped to use an MCP server she had configured in Claude Code. The command explained that MCP servers configured in Claude Code can't be attached to cloud routines. Earlier versions had shown only the bare message "No MCP connectors".

She typed `/remote-control` again to turn Remote Control off.